Go code that reads a Claude API response through the Anthropic Go SDK (module `github.com/anthropics/anthropic-sdk-go/v2`) gets plain values: a response struct's fields need no pointer dereference and no unwrapping. Details about a property, such as whether it arrived at all, live separately in a special field named `JSON`, whose members have the type `respjson.Field`. For an example struct `res` that has an `int` field called `Owners`:

```go
res.Owners              // ordinary int value
res.JSON.Owners.Valid() // method on the respjson.Field metadata
```